**We're on Slack Enterprise Grid and `@Claude connect` returned two codes. Which one?**

It depends on how much you want paired with Claude Tag. On Enterprise Grid, a Slack Org Owner or Org Admin who sends `@Claude connect` gets both. The code beginning `workspace_…` pairs a single workspace, and the one beginning `enterprise_…` pairs the whole grid. Direct messages are the deciding factor: one-to-one DMs with Claude Tag work only for people whose home workspace is paired. With the workspace code, people whose home workspace remains unpaired can't use them. If DMs should work for everyone, use the `enterprise_…` code and pair the grid.